Travelers at an airport information kiosk walk away when the screen shows an error. If the first model refuses, the kiosk's backend retries on another, and an answer matters more than the saving on caching.

Fallback credit, the Claude API beta behind that saving (`fallback-credit-2026-07-01`), has a redemption mode for this priority: `best_effort`. When the refusal's token fails its check, or redemption is unavailable, the retry is served anyway at the normal price, where `strict` would return an error.

Two hazards remain. If the token requires continuing the refused response and the retry starts over, it is served, so server tools run again and are billed again. A continued response whose token fails still receives a 400 error on models that reject prefill. The kiosk therefore needs an error path, and it should send the refused `content` back when server tools ran.